Different needs map to different parts of a Claude Code plugin. Running a command at a lifecycle point, after each edit for instance, is the job of a hook. Giving Claude a subagent to hand work to takes an agent definition. Extra tools come from a server that Claude Code connects to as long as the plugin stays enabled, an MCP server. Instructions Claude should pick up when they are relevant, or that you trigger as a command, go in a `SKILL.md` file and form a skill.